Picture a Go binary with a request handler whose Claude API calls belong in OpenTelemetry traces and a throwaway test routine whose calls do not. The Anthropic Go SDK covers this case with two clients in the same program. The handler's client receives the tracer provider, which produces the spans, through `option.WithTracerProvider(provider)`. The test routine's client is constructed with `option.WithoutOpenTelemetry()`.

```go
handlerClient := anthropic.NewClient(option.WithTracerProvider(provider))
testClient := anthropic.NewClient(option.WithoutOpenTelemetry())
```